When adding a tool to a namespace in the Model Context Protocol (MCP), an author should pick a name that no other tool in that namespace already uses. If `admin.tools.list` exists there, a second tool needs a different name. This follows from the SHOULD-level requirement that tool names be unique within their namespace, stated in SEP-986, the Final proposal created on 2025-07-16. For rules in force today, the current MCP specification and changelog take precedence.